Telling a transient ischemic attack apart from a stroke, classifying a stroke as thrombotic or hemorrhagic, and deciding whether an acute myocardial infarction occurred are three cases where a trial's outcomes rest on definitions. They serve as the examples for an instruction that outcome definitions be explained fully in the protocol. That instruction is found under Efficacy Assessments (Section 8.1) in the FDA clinical protocol template of the clinical-trial-protocol skill, part of the anthropics/healthcare GitHub repository.